**Anthropic C# SDK 12.40.0 and 12.42.0**

Version 12.40.0 of the Anthropic C# SDK, released on 2026-08-07, added support for four features: session budgets, the advisor tool, pinned inference location, and auto-loading of skills from GitHub. Version 12.42.0 came on 2026-08-19 and added two more, namely web search config for Managed Agents and memory for self-hosted sandboxes.